Tomás, a student in a housing clinic, asks for help with his case write-up and expects a statement of the law to start from. He is asked to draft it himself and wonders whether something went wrong.

Nothing did. The `memo` skill in Anthropic's Claude for Law School Clinics plugin (legal-clinic, in anthropics/claude-for-legal) follows a `pedagogy_posture` setting from the supervisor's guide, and its default value is `guide`. In that posture, the skill tells Claude to produce the IRAC structure (Issue, Rule, Application, Conclusion) and the research-gap list. It then asks the student to draft each rule statement from their own research rather than handing over a framework, and gives feedback on the draft.

Claude offers to fill in the framework rule for a section only when the student has tried once, so Tomás's next step is to write his attempt.